**Where a PTC script's printed output appears**

To see whether Claude's script succeeded and what it printed, look for the block that pairs a status line with stdout. In the Claude Cookbook's November 24, 2025 walkthrough of Programmatic Tool Calling on the Claude API, a feature that lets Claude call tools from code in the code execution environment, `claude-sonnet-4-6` ran an expense-analysis script. The script's outcome came back as "Success (exit 0)" together with its printed lines, such as `ENG001: Alice Chen - $9177.88`. The content block that carries this status and stdout is labeled Code Execution Result.